Moving a PHP service that calls Claude onto Amazon Bedrock or Microsoft Foundry changes who handles a refusal. The automatic retry in the Anthropic PHP SDK, `RefusalFallbackMiddleware`, only covers `->beta->messages` calls, and the clients for those two platforms offer no `->beta` through at least version 1.22.0. The retry therefore has to be implemented by hand. The affected classes are `MantleClient` (full name `Anthropic\Bedrock\MantleClient`) for Bedrock and `Foundry\Client` for Foundry.